Backing off does not suit every unavailable-service reply from the Compliance API. An organization's settings or encryption key, not load, causes a few 503s on the endpoints for local sessions, which run on users' machines. A 503 from Security posture may recur for a single organization. Two more exceptions are named in `error.details.error_code`: `organization_data_location_unknown`, and `deletion_not_run` accompanied by `x-should-retry: false`. Outside these four cases, the 1-second delay that doubles up to 60 seconds applies to 503, as it does to 502, 504, 529 and transient 500 responses.